Thinking off removes thinking tokens on the Claude models that accept the setting, but a latency test of it should record output tokens too. Some Claude models move their reasoning into the visible reply once thinking is disabled. Watching output tokens on the Claude API shows whether that is happening. Quality also needs checking on the eval, since this lever can cost a large share of it.